**Q: I've used MCP sampling before. What do the request and reply look like when they go through MRTR?**

In a Multi Round-Trip Requests (MRTR) exchange under the 2026-07-28 Model Context Protocol specification, sampling is an entry in the `inputRequests` map of the server's `InputRequiredResult`. It uses `"method": "sampling/createMessage"` with params such as `messages`, `modelPreferences` (`hints`, `intelligencePriority`, `speedPriority`), `systemPrompt` and `maxTokens`:

```json
{
  "capital_of_france": {
    "method": "sampling/createMessage",
    "params": {
      "messages": [
        {
          "role": "user",
          "content": { "type": "text", "text": "What is the capital of France?" }
        }
      ],
      "modelPreferences": {
        "hints": [{ "name": "claude-3-sonnet" }],
        "intelligencePriority": 0.8,
        "speedPriority": 0.5
      },
      "systemPrompt": "You are a helpful assistant.",
      "maxTokens": 100
    }
  }
}
```

The client's `InputResponses` entry reuses the key and carries `role`, `content`, `model` and `stopReason`:

```json
{
  "capital_of_france": {
    "role": "assistant",
    "content": { "type": "text", "text": "The capital of France is Paris." },
    "model": "claude-3-sonnet-20240307",
    "stopReason": "endTurn"
  }
}
```